The "Thinking" toggle, which can also be labeled "Extended", switches on or off the reasoning Claude does before responding in the Claude app. For a model with effort levels, click the model name next to the send button, mouse over "Effort" and flip the toggle. It isn't shown for models where thinking is always on. For other models, those without effort levels, click the model name and switch the "Extended" toggle.